A break profile, the first deliverable of a Claude API preserved-thinking migration, begins by stating five assumptions: scope, traffic classes, platform and model (for instance Claude Fable 5.1), enforcement status, and quality bar. A baseline follows, with three measures. The first is the share of conversations containing a break, where replayed thinking failed the check against the conversation sent. The second is the distribution of the turn at which the first break occurred. The third is coverage, or how much of the replayed slice sent thinking back.